Greg operates automated bookkeeping agents for a small accounting firm. He caps spending with a homemade timer that kills long runs, and he copies skill folders out of a GitHub repository by hand before each deployment.

Version 0.121.0 of the Anthropic Python SDK, released on 2026-08-07, added support for features that address both chores. Session budgets are the candidate for replacing the timer, and skills auto-loading from GitHub is the candidate for replacing the manual copying. The release also added support for the advisor tool and for pinned inference location.

Greg upgrades to 0.121.0 or later to use any of the four as delivered in that release. When he sets a Claude Managed Agents budget, he writes the amount in cents: "500" means $5, so a $20 cap is "2000".